Finding the brand guidelines generated by Tribe AI's Brand Voice plugin for Claude Cowork means looking in the user's working folder, at `.claude/brand-voice-guidelines.md`. An earlier file at that path is to be archived before the new guidelines are written there. Saving to this location is the seventh and last step that Claude is instructed to perform in the `/brand-voice:generate-guidelines` command.